**Is there one fixed Anthropic JWKS URL I can paste into my config for checking grants from Claude Managed Agents?**

Discover the URL from the customer issuer instead, which is the Anthropic URL that identifies the organization running the agents. For workload authorization grants (beta, available by request), the order is:

1. Match the grant's `iss` against a customer issuer you stored earlier. If nothing matches, don't fetch anything.
2. Read `/.well-known/openid-configuration` under that issuer URL.
3. Confirm that the document's `issuer` equals the same URL.
4. Download the keys from its `jwks_uri`.

For the issuer `https://identity.anthropic.com/issuers/iss_abcdefghijklmnopqrstuv`, step 2 reads:

```
https://identity.anthropic.com/issuers/iss_abcdefghijklmnopqrstuv/.well-known/openid-configuration
```

The grant's `kid` header then identifies which key verifies the signature.